By default, a Claude Code plugin starts enabled for a user who has no entry for it in the `enabledPlugins` setting. An author who wants it to start disabled changes that initial state in `.claude-plugin/plugin.json`, although the marketplace entry's value for the same field takes priority. Switching the value in a later release won't reach users whose `enabledPlugins` entry is already written, since that entry persists through updates. The field is `defaultEnabled`, and omitting it means `true`.

```json
{ "name": "deploy-tools", "defaultEnabled": false }
```